Claude Code versions before v2.1.299 could remove the wrong images in a long conversation containing many images. Instead of dropping the image that was over the limit, they could drop the ones you had attached most recently. As a result, the line `API Error: an image in the conversation could not be processed and was removed.` repeated on every turn, and Claude didn't see your new images. Updating Claude Code is the fix.